A woodworking app on the Claude API calculates cut lengths. Its developer sees "0.5 m" marked wrong where the key says "50 cm", while a reply listing six possible lengths passes because one matches. She wants to know how many of her 500 tests share such scoring faults.

A per-case auditor, one model call reviewing each eval case, can examine the grader (the logic deciding pass or fail) from a description of how it behaves. Three flags in the audit prompt cover it:

```
- grader_too_strict: are there clearly correct answers the grader as described would reject?
- grader_too_lenient: are there clearly wrong answers the grader as described would accept?
- trivially_cheatable: is there a shortcut that satisfies the grader without solving the task?
```

The rejected "0.5 m" is a `grader_too_strict` problem. Listing many lengths is a `trivially_cheatable` shortcut, and a wrong answer that still passes falls under `grader_too_lenient`.